A developer at a logistics startup built a shipment-email parser that calls the Claude API with the credentials he has used since the prototype. Freight companies now want to pay for their own parsing, and he asks which identity his server should use for those calls.

Linked billing, a beta feature of Claude Platform OAuth, requires a specific one. The back end sends each customer's requests as the app's operator service account. This is a non-human account that lives in the developer's own Claude organization. No other account can bill linked customers, so his personal identity or a teammate's won't work for that purpose. He moves the parser's customer-paid traffic to the operator service account and marks the requests that each freight company pays for. A customer's own OAuth access token also counts as that account, for that customer alone.